Dariel writes deploy scripts for a small game studio. While asking for help in a public chat, he pasted his whole shell environment, and one line held a secret that Claude Code had exported. He quit Claude Code and assumed the leaked value was dead.

That value was `CLAUDE_CODE_MESSAGING_TOKEN`, the token Claude Code exports for a session's inbox socket. The inbox socket is where other sessions on the machine, and scripts, deliver cross-session messages. Exiting Claude Code does not reliably end the token's life, because sessions can keep running in the background and the token can still work.

To revoke a `CLAUDE_CODE_MESSAGING_TOKEN` that was pasted or uploaded somewhere by accident, restart the computer that Claude Code runs on. Dariel saves his work and reboots the machine.